**Q: Are the Sisense charts in Claude just screenshots?**

They aren't static images. Charts and dashboards produced through the Sisense MCP connector render as live Sisense visualizations inside the Claude conversation, and they use the same engine as your Sisense dashboards. That means you can explore them where they appear. Rendering depends on one admin step: `https://*.claudemcpcontent.com` must be among Sisense's CORS allowed origins. If it is missing, charts and dashboards don't render and users get text only.